`POST /v1/organizations/telemetry_destinations` is the create call among the Claude API's beta Telemetry Destinations endpoints. It registers an OpenTelemetry destination for the organization, meaning a place to which the API exports spans. The path sits under `/v1/organizations`, and the destination it creates belongs to the organization.

```
POST /v1/organizations/telemetry_destinations
```